After a second organization is created under an existing Anthropic account, its Claude Code and Claude API traffic is not automatically covered by the no-storage arrangement that the first organization has. Nothing carries over from sharing the account. Coverage begins only when the account team turns the arrangement on for the new organization specifically. This is how zero data retention (ZDR) works: it is enabled on a per-organization basis.